**Choosing which plugins may push messages**

An operations manager at a delivery startup wants plugins to be able to push messages in Claude Code, but only the two that his team reviewed. He listed them in the company policy, and nothing changed.

Claude Code calls this capability channels, and two keys govern it. `channelsEnabled` allows channels for the organization. `allowedChannelPlugins` is the allowlist of channel plugins that may push messages, and it requires `channelsEnabled: true`, which he had left out:

```json
{
  "channelsEnabled": true
}
```

He should also know that setting `allowedChannelPlugins` replaces the default Anthropic allowlist rather than adding to it, so his list has to name every channel plugin he wants to permit. Both keys are managed-only: Claude Code reads them from a managed source, the settings an organization deploys, and they have no effect in user or project settings files.